**A screenshot returned mid-conversation during an eval run**

Suppose a tool in a Claude-powered app returns a screenshot while an eval case is running. Pasting its base64 encoding into the transcript would swell the trace and fill the report with unreadable characters. Eval hill-climbing, the practice of iterating on an app against a fixed eval, avoids that by saving the screenshot as its own file and leaving a pointer where it occurred in the turn: `![](<path from flow root>)` for images, a link for any other binary. Reviewers then get a thumbnail, and the analyzer can still inspect the original. That separately saved payload is called a sidecar file.